Keeping Anthropic's Managed Agents API while operating the server yourself is the purpose of self-hosted Claude Managed Agents. Its API is identical to that of the hosted service. Which step gets you in depends on your Claude Console organization. When that organization has been granted access already, signing in and switching to it is enough. When it hasn't, contact your Anthropic account team and request access.